**`after_id` and `before_id` on List API Keys**

`after_id` and `before_id` are the cursor parameters of the Claude API's beta List API Keys endpoint, `GET /v1/organizations/api_keys`. A cursor is the ID of an object that marks a position in the list. With `after_id`, the response is the page of results immediately after that object. With `before_id`, it is the page immediately before it. Both are optional strings.

```bash
curl "https://api.anthropic.com/v1/organizations/api_keys?after_id=apikey_01BcDeFgHjKmNpQrStUvWxYz" \
    -H 'anthropic-version: 2026-10-21' \
    -H "Authorization: Bearer $ANTHROPIC_API_KEY"
```